**Portfolio mode and Single-system mode compared**

The `/code-modernization:modernize-assess` command, in Anthropic's code-modernization plugin for Claude Code, takes stock of legacy code: inventory, complexity, debt, security and a recommended modernization pattern. Its two modes differ in scope, audience and what they collect.

| | Portfolio mode | Single-system mode |
|---|---|---|
| Arguments | `--portfolio <parent-dir>` | `<system> [--show-secrets]` |
| Scope | Every immediate subdirectory | One system |
| Intended use | A heat-map a steering committee can use to sequence a multi-year program | A fact-grounded brief a VP of Engineering could take into a budget meeting |

**What Portfolio mode collects.** Every system gets the same row of metrics:

- SLOC (source lines of code) and dominant language, from `cloc --csv`, else `scc`, else `find` + `wc -l`
- file count
- complexity, measured one way for all systems: `scc`'s per-file complexity summed and divided by KSLOC (thousands of lines), plus the most complex single file
- dependency freshness, meaning the age or pinned-version count of the manifest
- documentation coverage, which counts source files whose opening comment describes the file rather than holding just a license, and notes whether architecture docs are present
- the COCOMO index, a relative size measure used for ranking and never a timeline or cost

**What Single-system mode adds.** One of its steps is a technology fingerprint, where each finding rests on file evidence. It covers five areas: languages, frameworks and runtime versions; the build system and where manifests live; data stores such as schemas, copybooks, DDL and ORM configs; integration points such as queues, APIs, batch interfaces and screen maps; and test presence with a rough signal of coverage.